A catering firm has two integrations that both ask for quicker output: a menu-costing agent hosted on Claude Managed Agents, and a quote writer that calls Claude through a cloud platform. The developer upgrading both to Claude Fable 5.2 intends to swap the model names and leave the rest alone.

The `speed: "fast"` setting, which turns on fast mode, needs a decision in each place. In Claude Managed Agents, remove it when moving to Claude Fable 5.2 or Claude Mythos 5.2. It lives in the agent's `model` object, so that is where to delete it from the menu-costing agent.

For the quote writer, consult the "Availability of fast mode" list. If the list doesn't show the target model there, `speed: "fast"` comes out too. Messages API requests on the Claude API can keep the setting, since both models support fast mode there.